**Decision guide: one key per organization, or one key across a parent organization?**

Companies that run several organizations under one parent organization have to decide where to create their Admin API keys, the keys that manage and report on an organization.

*Does the program touch a single Claude Enterprise organization?* Create the key in claude.ai. A key made there covers that organization and no other.

*Does it need all organizations under the parent?* Check two conditions. The parent must be enrolled in Centralized Management, and it must include a Claude Enterprise organization. If either is missing, create a separate key in each organization.

*Do you already hold a claude.ai or Claude Console key that works across all organizations?* It keeps that access.

*Are both conditions met?* Go to the API keys page of admin.claude.com, https://admin.claude.com/api-keys, which sits under **Identity and access**. Keys under Centralized Management are both created and deleted there. The scopes decide who can do the work. Compliance API scopes call for the parent organization owner. A key with nothing but group scopes can be handled by a parent organization owner or admin.

*Is the goal usage and cost reporting for the whole parent?* That takes a `read:analytics` key at the parent organization level. Such a key is available only with Centralized Management, and at least one organization under the parent must be on the Claude Enterprise plan. A parent organization owner or admin opens the same admin.claude.com page, clicks **Create key**, names the key and selects `read:analytics`.